A developer of a budgeting assistant notices an agent name in the activity feed that nobody on the team defined: `anthropic.advisor`. It appears, delivers a message to the lead agent and then ends. The team wants to show these moments as "second opinion" in the interface.

This is an advisor consultation in Claude Managed Agents (beta). Consultations don't have a separate family of events. They emit the same thread events as any other session thread, under the reserved name `anthropic.advisor`, on the primary stream at `/v1/sessions/{session_id}/events/stream`.

The name sits in a different field depending on the event. On thread lifecycle events, such as `session.thread_created`, look at `agent_name`. On the delivery of the advice itself, look at `from_agent_name`. The existing event handler keeps working, and the team only adds a comparison against that string in both fields. When the consultation ends, the advisor thread terminates.